**What does "environment" actually mean in Claude Managed Agents? Is it like env vars?**

No. In Claude Managed Agents (beta), an environment is the setting that determines where your agent's tools and code execute. That execution happens in a sandbox: an isolated workspace, a container for example, in which the agent runs commands and works with files.

There are two kinds to pick from. The default is a cloud environment, where Anthropic runs the sandbox for you. The alternative is a self-hosted sandbox, which you run on your own infrastructure. So when you choose an environment, you are deciding whose machines carry out the agent's commands and hold its working files.